**When too many MCP Inspector tabs are open**

Requests from an MCP Inspector web client tab can end up waiting when enough Inspector tabs are open to exhaust the browser's connection pool, because the browser puts them in a queue and does not fail them. Closing another Inspector tab is the remedy, and until that happens the affected tab cannot work properly. A tab that notices the situation brings up the Active Sessions list with the warning **Browser connection limit reached**, which goes away after the waiting request has completed.